An airport information kiosk streams answers from Claude Opus 5.6 and rebuilds each assistant turn from the words it displayed. Blocks that showed nothing on screen never reach the stored history, and follow-up questions are sent without them.

Claude Opus 5.6 has preserved thinking, and its assistant turns must go back exactly as received. A thinking block with empty text is complete: the reasoning sits, encrypted, in the block's `signature`. The kiosk should store each response's entire `content` array, empty-text thinking blocks included, and return it in the original order on the next Claude API request. What appears on screen can be derived separately.

Stream parsers like this one are a known way to break the rule, along with serializers and filters, so all three deserve a check. One exception exists: a turn that contains a `fallback` block follows a rule of its own.